"Which outbound connection should we open for mail?" asks the firewall request form at a ski resort. The developer behind the resort's lift-maintenance scheduling agents sees that the mail provider offers both 465 and 587.

The answer is 587. A self-hosted Claude Managed Agents server sends risk detection alerts, which report high-risk sessions and paused agents, through an SMTP server. The port comes from `mail.port` (environment variable `CMA_MAIL__PORT`), which defaults to `587`, so she can leave the setting out. Her server must reach the SMTP server directly on that port.

Port 465 isn't an option. The server connects only with STARTTLS, and it doesn't start if `mail.port` is `465`. Written out in the settings file, the default looks like this:

```yaml
mail:
  host: smtp.example.com
  port: 587
  from: cma-server@example.com
  recipients:
    - alerts@example.com
```

The SMTP server also has to offer STARTTLS with a certificate that her server trusts.